Kenji is adding "open groups" and "close groups" buttons to the host panel of a book-club app on Windows. The rooms already exist, and he needs to know which object launches them and how to avoid a launch that cannot succeed.

Once breakout rooms are created, the Zoom Windows Meeting SDK hands their management to the Admin role, `IBOAdmin`. `StartBO()` starts the rooms and `StopBO()` stops them. The Zoom plugin's example calls `CanStartBO()` before starting, and when it returns false, the advice is to check that rooms are created and users are assigned.

```cpp
if (!admin->CanStartBO()) {
    std::cerr << "[BO] Cannot start BOs - check if rooms are created and users assigned" << std::endl;
    return;
}
bool success = admin->StartBO();
```

His close button calls `admin->StopBO()`, which also returns a bool for success.